Classmethod, a Japanese cloud integrator, integrated Claude Code across its coding workflows, from initial implementation through to final review. Anthropic's customer story lists three uses within that range: Claude Code generated entire logic blocks from detailed designs, helped developers understand existing codebases 90% faster, and created comprehensive test suites.